# Browser work on signed-in sites with Claude Code and Claude in Chrome

Claude Code's Chrome integration connects a coding session to the Claude in Chrome browser extension (version 1.0.36 or later). Claude opens new tabs in a visible window and shares the browser's login state, so any site you are already signed into is reachable. The integration needs a Pro, Max, Ultra, Team, or Enterprise plan and a `/login` sign-in. It isn't supported with API keys, `claude setup-token` tokens, third-party providers, or WSL. Start a connected CLI session with `claude --chrome`.

**Writing into a document.** Google Docs needs no API setup. Give Claude the document URL and say what to write:

```text
Draft a project update based on the recent commits and add it to my
Google Doc at docs.google.com/document/d/abc123
```

Claude opens the document, clicks into the editor, and types the text.

**Reading from a page.** Extraction runs in the opposite direction, from the web to your files:

```text
Go to the product listings page and extract the name, price, and
availability for each item. Save the results as a CSV file.
```

Here Claude navigates to the listings, reads what the page contains, and compiles it into a structured format.

**Crossing several sites.** One request can involve more than one website. You might ask Claude to check your calendar for tomorrow's meetings, look up the company website of each external attendee, and add a note about what that company does. Claude works across tabs to collect the information and finish the workflow.

When any of these tasks reaches a login page or a CAPTCHA, Claude pauses and asks you to handle it manually.